Having repaired a Kubernetes deployment for a moving company's dispatch tools, a developer turns to a similar job on a plain container host and hunts for the place to save the fresh installation credential.

There is none to find, because the two ways of deploying a Claude Enterprise MCP tunnel handle a new setup token differently. On Helm, the token is stored ahead of time in a Secret named `tunnel-setup` in the `mcp-tunnel` namespace. On Docker Compose, the storing step is skipped, and the developer pastes the token at a prompt when running setup on the first host.

Either way, an Owner creates the token under **Setup tokens** on the tunnel's page and revokes it once setup passes; on Helm, the `tunnel-setup` Secret is deleted then too. An install with another name uses it in place of `mcp-tunnel`. Research preview tunnels require release 3.0.0 or later.